**We haven't tagged a single project yet. Does that block us from reporting on tagged chats?**

It doesn't. Tagged projects are optional for a Usage and Cost Analytics API report that includes chat and session tags, the labels on chats and on Claude Code and Cowork sessions outside claude.ai projects.

You do need to complete the prerequisites shared with a report by project tag: access, a tag key (such as `cost_code`) and an Analytics API key. Beyond those, an owner has to let members add the tag to chats and sessions by setting its **Chats and sessions** setting to **Optional** or **Required**. The feature is in beta and limited to eligible Claude Enterprise organizations.